**Q: When Claude codes up a new state's rules for FreshTrak, people at Mid-Ohio Food Collective still check them before release, don't they?**

They do. Each state that adopts FreshTrak, the Food Collective's pantry platform, brings its own eligibility logic, reporting formats and consent language. Claude implements those rules, but Anthropic's case study says the Food Collective's engineers and local program staff still own the content expertise and the relationships with state agencies. Their part has three steps. They interpret each requirement, they review every rule that Claude implements against the state's guidance, and they sign off before anything ships. Before Claude, adapting FreshTrak to each state had always been done by hand.